**What span name should I filter on for `POST /v1/chat/completions` traffic to Claude, and will the prompt text show up at my collector?**

Filter on `anthropic.chat.completions.create`. API tracing began covering requests to the Claude API's OpenAI-compatible endpoint, `POST /v1/chat/completions`, on December 15, 2026, and those requests are traced with that span.

As for the prompt text, look at how the telemetry destination is configured. A destination set to Full content also receives the prompts and responses of these requests. If you already had a Full content destination for other Claude API traffic, expect prompts and responses from the OpenAI-compatible endpoint to arrive there as well.